A new Claude API account comes without free credits. Its owner can get started in one of three ways:

* Purchase credits on the Billing page of the Claude Console (`platform.claude.com/spending/billing`), spending at least $5 USD.
* Claim the monthly API credits that come with a Claude Max, Ultra, or Team plan, if the owner has such a plan.
* Ask Anthropic sales at claude.com/contact-sales about a trial, if the API is being evaluated for enterprise use.